**Now that Claude streams thinking titles, I can delete my loading spinner, right? Every thinking block starts with one.**

Keep the spinner, because a title isn't guaranteed. On the Claude Messages API, thinking titles are beta status lines that stream while Claude thinks, requested with `thinking.display` set to `"titles"` and the `thinking-display-titles-2026-12-01` header. A single thinking block can have several titles, and it can also have none.

Show your own indicator from the start of the request and leave it up until a title arrives. After that, display the most recent title. If a block produces no title, the user still has your indicator to show that work is under way.